**We're verified for Claude Mythos 5.1, but I want a cheaper model for routine traffic. What changes if I send it to Claude Opus 5.6 or Claude Sonnet 5.6?**

Price, knowledge cutoff and default effort change, and the size limits stay the same.

| Model | Input / output per million tokens | Default effort | Reliable knowledge cutoff |
| :-- | :-- | :-- | :-- |
| Claude Mythos 5.1 | $10 / $50 | `high` | June 2026 |
| Claude Opus 5.6 | $4 / $20 | `medium` | October 2026 |
| Claude Sonnet 5.6 | $2 / $10 | `medium` | October 2026 |

All three have a 1M-token context window and a 128K maximum output on the synchronous Messages API. Watch the effort default on the Claude API: effort steers how much the model thinks, and requests that leave it unset get `medium` on the two cheaper models.